**`anthropic_beta_vault_credentials`**

`anthropic_beta_vault_credentials` is a data source in the Anthropic Terraform provider, which is in public beta and is installed from the source address `anthropics/anthropic`. The data source lists the credentials that belong to one vault. It takes a single required argument, `vault_id`, a String that identifies the vault whose credentials should be listed. Every other argument is optional, so a minimal configuration needs one line inside the block.

```hcl
data "anthropic_beta_vault_credentials" "example" {
  vault_id = var.vault_id
}
```